**Q: My long-running agent on Claude's Messages API is slow to start replying deep into a conversation. Separately, can a long response be picked up where it left off?**

Two Messages API features address these. Message threads give long-running agents a faster time to first token, which is the wait before the response begins. They work by sending only the new messages on each request, and the gain shows especially in long conversations like yours.

For the second question, look at Resumable Messages. It continues a long response from the point where it stopped, using a resumption token.